Three Claude plans in the US, namely Pro, Max, and Ultra, are where Personal Finance is in beta, as the Claude changelog stated on December 18, 2026. Included within Personal Finance is a setting that lets users open it without showing their balances to people nearby, leaving chats unhidden. That setting is called privacy mode.